Dariela runs operations at a small landscaping firm and wants Claude to follow her quoting routine the same way every time. She has never packaged instructions for Claude before, and the list of documentation in front of her is long enough that she doesn't know which page to open first.

Anthropic's Complete Guide to Building Skills for Claude gives a reading order for exactly her position. Someone building a first skill should start with the Best Practices Guide, then refer to the API docs as needed. The API material is for consulting when a question comes up, and the Best Practices Guide is the starting point.

The guide's list of official Anthropic documentation has four entries: the Best Practices Guide, the Skills Documentation, the API Reference and the MCP Documentation. Dariela opens the first one and keeps the API docs for later questions.